`kubectl logs --previous` reads the last run's output from one pod of a Kubernetes Deployment of Claude Code self-hosted runners:

```bash
kubectl logs --previous -n claude-runners deploy/claude-runner
```

When that run was a failed start, the `[runner:fatal]` or `error:` line that gives the reason is among the last lines of the output. The command covers a single pod; to read another pod's last run, name that pod in place of `deploy/claude-runner`. Self-hosted environments are in public beta on Team and Enterprise plans.